`agent.multiagent`, in a Claude Managed Agents session object on Amazon Bedrock (beta), is the resolved multiagent orchestration configuration of the session's agent. It is null when the agent is single-threaded. Otherwise it is a `BetaManagedAgentsBedrockSessionMultiagentCoordinator` object with `type: "coordinator"`. Its `agents` array is the roster: the full agent definitions that the coordinator may spawn as session threads.